With forty plugins to review and one afternoon, Kenji wants to start with those that connect to outside tools. His current method is unzipping each archive and skimming it.

The Plugins API for Claude Enterprise organizations does a first sort in the Plugin object's `reach` field, which says how far the served version (the one claude.ai gives members) reaches. `remote` means the version declares an MCP server or a CLI, or something that counts as one. `privileged` applies to a version that is not `remote` but has things such as hooks, settings or pre-approved tools. `contained` covers a version that is neither. The field is `null` when the version is not classified.

Kenji can open the `remote` ones first, then the `privileged` ones, and treat `null` as unclassified rather than as `contained`.